`group.claude_tag_user_id` is the field that identifies the person in each row when the Analytics API's beta cost endpoint (`/v1/organizations/analytics/cost`, for Claude Enterprise organizations) is grouped by `claude_tag_user_id`. It holds a Slack user ID, for example `U0123ABCDEF`, and not a claude.ai user ID. The field can also be null. A null row represents Claude Tag spend that has no attributed user.